**My script that reads hillclimb's state.json crashed because `scores` was `{}` on one rep. Corrupt data?**

Check that rep's `status` field first, because an empty object is expected for an unsuccessful run. In the hillclimb state schema (v2), a `RepResult` (one run of a case) carries `status` only when the outcome is not `'ok'`, for example `'truncated'`. Such a rep has `{}` as its `scores`. A successful rep has no `status` field at all.

```json
[
  { "rep": 0, "scores": { "quality": 8 } },
  { "rep": 1, "status": "truncated", "scores": {} }
]
```

Rep 0 succeeded and rep 1 did not. Have your script test whether `status` is present before it looks up a metric, and don't compare against `"ok"`, since that value isn't written.